**Q: We're about to discuss adding an agent at our next team meeting. Any good questions to put on the agenda?**

Claude Academy's course "Building Effective Human-Agent Teams" offers two reflection questions in its lesson on what a strong team looks like:

- Which recurring job on your team has no clear owner today?
- Who on your team would say yes or no to an agent's unrequested proposal?

The first connects to clear roles, one of the course's four principles for teams of people and AI agents. The second concerns work an agent suggests without being asked. The course notes that an agent that knows the team's goal, its north star, can bring useful work toward it, and this question asks you to name who would approve or decline such a proposal.